**Four kinds of change that send you back to the test**

Letting people edit or extend a result by prompting is one change that can't be made to a Claude offering without a fresh review. The same goes for accepting a new content type like links or file uploads, displaying Claude's output in a place that showed only your own data, and introducing a chat box, a custom instructions field, or an API. Ahead of any of them, classify the offering again as promptable (instructions and output both open-ended) or non-promptable (at least one reliably limited).